An engineering manager at a logistics firm has to plan a move of her team's codebase to a new language. She can't decide whether to check the work at every stage or to run the whole job, see what breaks, and start over.

Anthropic's July 16, 2026 article "How Anthropic runs large-scale code migrations with Claude Code" describes both routes. Its six-step process mostly follows the methodology Jarred Sumner used to port Bun from Zig to Rust, with reviews and gates at each stage. Mike Krieger's Python-to-TypeScript port had a similar overall structure and similar loop workflows, but a different rhythm. He ran the entire migration end to end, revised the rules and the workflow based on the results, and ran it again. He discarded the output each time until the third run.